The HIPAA configuration for Claude Enterprise organizations shows up in three places in a local Claude Code session. At startup, Claude Code prints `Per your organization's policy, some features are limited · /status for details`. A `HIPAA configured` tag appears at the right of the footer, below the prompt; before v2.1.286 it read `HIPAA`. The **Status** tab of `/status` lists `HIPAA` on the `Organization configuration` line. This check confirms local sessions only, and the result is the same under the earlier (local mode) configuration and the unified one.